**`REPL` ask rule and subagents**

The `ask` rule for `REPL` makes Claude Code prompt you before each piece of JavaScript starts in Code Mode, an experimental feature in which `REPL` is the tool that runs Claude's code. In `~/.claude/settings.json` it looks like this:

```json
{
  "permissions": {
    "ask": ["REPL"]
  }
}
```

With this rule in place, Claude may report that the code can't start a subagent. If that happens, remove the rule.